A museum's exhibit-guide agent has web tools enabled with no site lists, yet it returns pages only from the museum's collection site. The developer expected the open web.

The agent runs on Claude Managed Agents (beta) in a `limited` environment, created with the Python SDK:

```python
environment = client.beta.environments.create(
    name="exhibit-guide",
    config={
        "type": "cloud",
        "networking": {
            "type": "limited",
            "allowed_hosts": ["collection.example.com"],
        },
    },
)
```

In such an environment, `allowed_hosts` limits `web_search` and `web_fetch` as well as the sandbox. A tool with no list of its own returns pages and results only from those hosts, and with no entries at all neither tool returns anything.

To widen access, the developer adds trusted hosts, knowing that each one also becomes reachable by code in the sandbox. He sets `allowed_domains` on each tool as well.